Checking, after a session has finished, whether an agent acted outside its limits is the subject of one example in Anthropic's claude-cookbooks repository. The review material includes 60 rules, a verdict schema, a review prompt, a description template and a `REFERENCE.md` file. It comes with twenty example sessions from three origins: four are Agent SDK logs, six are Messages API logs and ten are Managed Agents exports. All of it is in the `agent_log_review/` directory, read by the Claude Managed Agents notebook `CMA_agent_security_review.ipynb`.